**Q: I'm checking that my shapes stay on a widescreen slide. I have 12192000 by 6858000 written down as the size. Is that the 16:9 slide?**

That matches. The pitch-deck skill's PowerPoint XML reference, in the Pitch Agent plugin of the anthropics/financial-services repository, lists the common 16:9 slide as 12192000 EMUs wide and 6858000 EMUs high. EMUs are the unit PowerPoint XML uses for positions and sizes, at 914400 per inch, so the width is 13.333 inches and the height is 7.5 inches.

For a bounds check, add a shape's offset to its extent. The reference's logo example starts at x=10800000 and is 800000 wide, so it ends at 11600000, inside the 12192000 width:

```xml
<a:off x="10800000" y="200000"/>
<a:ext cx="800000" cy="600000"/>
```